**Q: What gets written down for each candidate in the Claude Security attack surface stage?**

Five things. Stage 1 (Default Attack Surface Reduction) of the Claude Security plugin's attack-surface-analysis skill looks for candidates, which are pieces of code reachable in the default configuration but unused by any default functionality. For each one, Claude records:

1. the entry point,
2. the authentication required,
3. the interaction required,
4. the code path, and
5. the lines of code (LoC) that become reachable.

These records are kept under `findings/`, each named for the candidate's id. The purpose of storing them this way is that every claim can be checked against a trace.